**Our coding assistant puts the current git status and working directory in the system prompt so the model stays oriented. A teammate says that hurts Claude Fable 5.2. How could a helpful header do harm?**

Claude Fable 5.2 has preserved thinking: in the Claude API, every `thinking` block's `signature` records the `system` prompt, the tools and all earlier messages, and later requests must match that record. If git status is recomputed per request, the prompt changes, and the reasoning after the edit point is dropped or the request fails.

Check `system` and the first user message for anything computed per request: date or time, working directory, an account or user line, git status, memory or instruction files re-read from disk, feature flags, model or client version strings, and token or turn counters.